**We operate a Claude apps gateway and would love to show developers a short message of our own while they're signing in. Is there a place for that?**

There is. Claude Code 2.1.319 added an optional setting called `login_notice` to the Claude apps gateway. It holds a message defined by the operator, meaning whoever runs the gateway, and that message shows up in two places: on the gateway's browser verification page and on Claude Code's sign-in screen. A developer signing in through the gateway can therefore see it in the browser as well as in Claude Code. Because `login_notice` is optional, you only configure it if you have something to display.